**`response.usage` as a test of multi-turn prompt caching (Claude Python SDK)**

`response.usage` reports how a Claude Messages API request used the prompt cache. Printing it after each turn shows whether incremental caching with `cache_control` is set up properly:

```python
print(response.usage.model_dump_json())
```

In a working multi-turn setup the fields read as follows:

- `cache_read_input_tokens`: tokens in the conversation up to the previous turn.
- `cache_creation_input_tokens`: tokens in the new assistant and user turns.
- `input_tokens`: a minimal number.